**We're choosing a Microsoft Foundry deployment for Claude and want to upload PDFs once, then reuse them across requests. Does the deployment type matter?**

It does. PDF support is stable on Microsoft Foundry, but the upload-and-reuse pattern you describe depends on `file_id` sources, where a `document` content block points to a file uploaded with the Files API. On Foundry, `file_id` sources need a Hosted on Anthropic deployment.

If reusing uploaded PDFs by ID is central to your design, pick a Hosted on Anthropic deployment. On any other Foundry deployment, you won't be able to reference PDFs by `file_id`.